An operations coordinator with no coding background read how a project manager shipped an iPhone app, and she wants to know where he posts about his methods.

That builder is Kostiantyn Vlasenko, creator of the stress management app Respiro. In the May 1, 2026 Claude Code Day Zero Questionnaire™, the set of questions Anthropic asks founders in its "Day zero: founder stories" series, he said he actively ran a Threads account. There he shared what he was building, his experiments and his Claude workflows, and he helped others set up their own systems.

Vlasenko mentioned the account while answering a question about how many browser tabs he had open, which was around 5. He did not give the account's handle in that answer, and his description reflects his activity as of May 2026.